`window.zoomSdk` is a global that the Zoom Apps SDK's CDN script defines. Because it already exists, declaring `let zoomSdk` in app code causes `SyntaxError: redeclaration of non-configurable global property`. The zoom-apps-sdk skill in the partner-built Zoom plugin lists this among its critical gotchas and gives two fixes: a different variable name, or the NPM import.

```javascript
// CORRECT - use different variable name
let sdk = window.zoomSdk;

// ALSO CORRECT - NPM import (no conflict)
import zoomSdk from '@zoom/appssdk';
```